A novelist on Claude's Ultra plan has months of conversations about his manuscript, along with many artifacts. When the Artifacts row is no longer in his Claude Desktop sidebar, he worries that the work went with it, and he is unsure where to click.

Nothing was lost. The Artifacts row became Your library, which holds chats and artifacts together, and the Claude changelog entry of December 14, 2026 told users, "Your existing chats and artifacts are all still there."

Getting started takes one step: he opens Your library in the sidebar, where the row sits between Projects and Scheduled. From there he can return to older chats and to his artifacts. The same step works on the Free, Pro, Max, and Ultra plans on the web and Claude Desktop, while Team and Enterprise plans and the mobile apps keep the Artifacts row.